Order and resources can rule out running agents side by side. If one agent must build on another's output, if context has to accumulate in a particular sequence, or if a task depends on a set order of operations or on deterministic results from a defined sequence, simultaneous execution is a poor fit. The same holds when limits like model quotas make concurrent processing inefficient. Anthropic's "Building Effective AI Agents" guide names these as conditions for avoiding parallel workflows.